**`<ideal_output>` followed by an explanation**

The `<ideal_output>` XML tag holds the example output in a prompt for Claude, and an explanation of why that output is good can be placed right after the closing tag. For a prompt about an athlete's meal plan, the pattern looks like this:

```xml
<ideal_output>
[Your example output here]
</ideal_output>

This example is well-structured, provides detailed information 
on food choices and quantities, and aligns with the athlete's 
goals and restrictions.
```

The bracketed line is a placeholder to replace with the real example output.